**A conversation while porting a Skill inventory script**

Two developers are moving a Python script that calls the Claude Skills API over HTTP off the `skills-2025-10-02` beta header. The script inventories their custom Agent Skills, which are uploaded folders of instructions and scripts.

**Mara:** I removed the header and the report broke. It can't find `display_title`.

**Ilan:** That field is `display_name` now, and `latest_version` became `latest_version_id`. The `source` comparison changes too, because `source` is an object instead of a string:

```python
# With skills-2025-10-02
row = (skill["display_title"], skill["latest_version"])
is_custom = skill["source"] == "custom"

# Without the header
row = (skill["display_name"], skill["latest_version_id"])
is_custom = skill["source"]["type"] == "custom"
```

**Mara:** That fixed it, but the list is one Skill short. I still have its ID, and `GET /v1/skills/{skill_id}` returns 400.

**Ilan:** Did we start retiring that one under the beta? Back then a Skill couldn't be deleted while any version existed, so we deleted the versions first.

**Mara:** Yes, and we never deleted the Skill itself.

**Ilan:** Then it has no current version to return. That explains both the 400 and the gap in the list. Upload a version if you want it back in the list, or delete it, which is still allowed.

**Mara:** Should the retirement routine keep removing versions one at a time?

**Ilan:** It doesn't need to. Without the header, one `DELETE /v1/skills/{skill_id}` takes the Skill and all its versions, and SDK deletes through `client.skills` or `client.beta.skills` do the same after migrating. The old refusal protected us from mistakes, so we should write our own check to replace it.